**When I update an agent in Claude Managed Agents, fields that I leave out of a custom tool keep their old values, like a patch. Correct?**

No. Updates replace `tools`. If an update sends a custom tool without its `permission_policy`, the policy silently resets to the default, `always_allow`. A refund tool that was `always_ask` would lose its approval step without any notice. Send the policy again whenever an update includes the tool:

```json
{
  "tools": [
    {
      "type": "custom",
      "name": "issue_refund",
      "description": "Refunds an order's payment to the customer.",
      "input_schema": {
        "type": "object",
        "properties": { "order_id": { "type": "string" } },
        "required": ["order_id"]
      },
      "permission_policy": { "type": "always_ask" }
    }
  ]
}
```

This holds even when the edit only touches the description or the `input_schema`.